A developer at a bookshop wants recommendation cards to fill in while the model is still writing its request.

In anthropics/commerce-agents, a component spec with an `enrich_partial` hook renders while its arguments arrive. The request marks its tool `eager_input_streaming` through `with_eager_input` in `commerce_common/prompt_assembly.py`. The orchestrator parses the buffer with `parse_partial_json`, which leaves out a string still being written along with its key. It calls `enrich_partial` and yields a `ui_partial` event whenever `partial_signature` changes, or on every visible change with `eager_partial_frames` on the config.

The final `ui` event carries the same `stream_id` and replaces the partial, so her client swaps it in by that id. Input that streams as text that is not JSON comes back to the model as an error result, and the round goes on.